**A four-minute revert and a test that never shipped**

Four minutes was the recovery time once commit 5d0c7aa was reverted in a fictional cart latency incident. That commit had introduced an N+1 query, turning a single query per request into a separate query for each item. A follow-up assigned to storefront called for a regression test on query counts in CI (continuous integration), covering the checkout and cart handlers, but it did not ship and remained open as of April. These details come from INC-2101, the sample incident record of 2026-02-11 in the "Ship Your First Managed Agent" workshop that Anthropic keeps in anthropics/cwc-workshops.